The tenant-level Config page in Claude for Government is intended for tenant administrators. These are the people who set product settings, and enforce them, across every organization in their tenant. The page appears in the tenant view of the admin portal under **Settings > Config**. From there, a tenant administrator sets tenant-wide defaults for product behavior, locks settings so that organizations can't change them, and previews how a change would affect each organization.